Ingrid inherited the device-management profile for her university department's third-party (3P) Claude Desktop deployment. It contains `trustBootstrapLocalExec`, while a colleague's newer profile has `trustBootstrapDelivery`. She wondered whether these were two settings and whether hers had stopped working.

They are one key under two names. Claude Desktop v1.26832.0 (2026-08-06) renamed `trustBootstrapLocalExec` to `trustBootstrapDelivery`. The reason was scope: the key now covers sign-in targets as well as helper scripts and connectors. Setting it to `true` accepts, for everyone in advance, settings that would otherwise go through the one-time bootstrap consent prompt.

The previous name continues to work in existing profiles, so Ingrid's profile needs no urgent edit. She should note that the key covers more than the old name suggests, and write `trustBootstrapDelivery` in new profiles.